**Device Hub and deferred simulator shutdown**

Device Hub, where Xcode 27 manages simulator devices, postpones the automatic shutdown of simulators that Claude Code Desktop booted for its iOS Simulator pane (public beta on macOS). When Device Hub alone was running at shutdown time and Claude Code Desktop is still open, the devices shut down after Device Hub quits. In two cases Claude Code Desktop doesn't shut them down: when Apple's Simulator app was running, and when you quit Claude Code Desktop before Device Hub quits.